**`claude auth logout` and `claude auth login` to opt out of API credits**

The `claude auth logout` and `claude auth login` commands, run in the terminal, let a subscriber stop Claude Code from offering API credits:

```
claude auth logout
claude auth login
```

During login, authenticate with only Pro, Max, or Ultra plan credentials and add no Claude Console credentials. Claude Code then uses the plan and doesn't prompt for API credits at the limits. Usage credits, which extend use past plan limits, can still be spent if turned on; turning them off in Settings > Usage restricts Claude Code to the plan allocation.